A developer building a travel-planning chat app pastes a snippet from an old tutorial to avoid paying full price for the same destination guide on every turn. Running it with Anthropic's TypeScript SDK throws:

```text
TypeError: Cannot read properties of undefined (reading 'messages')
```

The snippet targets prompt caching on the Claude API, which reuses an already processed prompt prefix. With that feature, this error typically comes from outdated code examples or shows up after an SDK upgrade. The beta prefix is not needed, since prompt caching is available on `client.messages`. Instead of:

```typescript
client.beta.promptCaching.messages.create(/* ... */);
```

the app should call:

```typescript
client.messages.create(/* ... */);
```

To turn caching on for that call, the request includes `"cache_control": {"type": "ephemeral"}` at its top level, or a `cache_control` breakpoint on an individual content block.